**`notifications/claude/channel/permission_request`**

`notifications/claude/channel/permission_request` is the notification a Claude Code channel with permission relay receives when a permission dialog opens. Claude Code triggers the handler, not Claude. It carries `request_id`, `tool_name`, `description` and `input_preview`; treat the last two as untrusted. The TypeScript sample `webhook.ts` matches the method with a zod schema, `PermissionRequestSchema`, and forwards the fields through its outbound `send()` function. Channels (MCP servers pushing events into a session) are in research preview, with explicit enablement required for Team and Enterprise.

```ts
mcp.setNotificationHandler(PermissionRequestSchema, async ({ params }) => {
  send(
    `Claude wants to run ${params.tool_name}: ${params.description}\n` +
    `${params.input_preview}\n\n` +
    `Reply "yes ${params.request_id}" or "no ${params.request_id}"`,
  )
})
```